Harvest tallies at an orchard cooperative end up in spreadsheets, graded by the co-op's own fruit-sizing rules. The developer drafted the assistant's abilities as a list of bare names plus the number 1 for the rules' revision.

In Claude Managed Agents (beta), these abilities are skills, and the `skills` array on the CreateAgent body holds objects. Every entry names a `type` and a `skill_id`. The spreadsheet ability is an Anthropic skill, with type `anthropic` and ID `xlsx`. The sizing rules are a custom skill, with type `custom` and an ID such as `skill_abc123`.

```json
"skills": [
  { "type": "anthropic", "skill_id": "xlsx" },
  { "type": "custom", "skill_id": "skill_abc123", "version": "1" }
]
```

The draft's revision number also needs changing. A custom skill's `version` is written as the string `"1"`, in quotes, and not as the number 1.